**Q: Which parts of a listing get graded in the seo-ai-visibility catalog refresh?**

A: Four fields per product: the title, the description, the image alt text, and the SEO title and description (counted together as one field). The catalog refresh, which is the bulk product pass in the `seo-ai-visibility` skill of Anthropic's Small Business plugin, marks each field pass or fail and attaches a reason. It also recommends a fifth check for duplicate descriptions, since stores routinely have the same paragraph on forty products. Claude flags those repeats as clusters of products sharing text. In the skill's sample scan of 412 products, that check appears as:

```
Duplicate description text      94   23%  (11 clusters)
```